**Timeline of a Full Protocol run in the clinical-trial-protocol skill**

Anthropic's anthropics/healthcare GitHub repository includes the clinical-trial-protocol skill, which drafts protocols for medical devices or drugs. A Full Protocol run passes through six steps in order. Each step follows its own instruction file in `references/`, and output is saved as waypoints, which are files in the `waypoints/` directory.

- **Step 0** follows `00-initialize-intervention.md` and collects device or drug information.
- **Step 1** follows `01-research-protocols.md` and looks for similar trials, FDA guidance and published protocols. These first two steps write JSON waypoints, small structured files of 1-15KB that are meant for programmatic access and are easy to parse and reference.
- **Step 2** follows `02-protocol-foundation.md` and generates sections 1-6.
- **Step 3** follows `03-protocol-intervention.md` and generates sections 7-8.
- **Step 4** follows `04-protocol-operations.md` and generates sections 9-12.
- **Pause.** Once Step 4 has succeeded, the skill tells Claude to stop and display the exact Protocol Completion Menu, with no improvised alternatives. The user chooses among reviewing the protocol in an artifact, concatenating the final protocol (Step 5), and exiting to review later. Claude is to wait for that choice before proceeding.
- **Step 5** follows `05-concatenate-protocol.md` and performs the final concatenation.
- **Final summary.** The run ends with a completion message giving the intervention's name, type (device or drug) and indication, and the protocol's design, sample size, endpoints and duration. It lists the completed steps, the waypoint files and the location of the deliverable, `waypoints/protocol_complete.md`. It also carries disclaimers that an FDA Pre-Submission, biostatistician review and IRB (institutional review board) approval are required.